**Worked example: a parabola, a line and a surface with Graphing Calculator**

Graphing Calculator is a plugin in the Claude marketplace. Its listing says that a user types a formula and gets its graph, with zeros, high and low points and crossings calculated and marked. A small piece of algebra shows what those marked features mean.

Take the parabola y = x² − 4. Its zeros are the places where the formula's value is 0, which happens at x = −2 and x = 2. It has one low point, at (0, −4), where the curve stops falling and begins to rise. These are the kinds of points that the plugin works out and marks on the drawing.

Now add the line y = x + 2. The plugin lets several formulas share one graph, so the line and the parabola can appear together. Setting x² − 4 equal to x + 2 gives x = −2 and x = 3, so the two graphs cross at (−2, 0) and (3, 5).

A third step leaves the flat plane. An expression such as x² + y² depends on both x and y, and the plugin can draw a formula in x and y as a surface in 3D.

All three shapes fall within the stated purpose of the plugin's `graphing-calculator` component, which is described as being for use when someone wants the graph of a formula. Its description names lines, parabolas and 3D surfaces among its examples, alongside sine curves, circles, inequalities, and polar or parametric curves, and it mentions tasks from physics and engineering.